The contractor who built a wedding planning assistant wants to wind down an Amazon S3 bucket that three Claude Platform workspaces write to. Her first instinct is to cut the AWS permissions and tidy up the settings afterward.

The bucket is customer-owned storage for Enterprise Frontier Safeguards (EFS), which is in beta, and her plan runs backward. In the Claude Console, the order is fixed:

1. Take the bucket off each of the three workspaces, on each workspace's Data retention page.
2. Keep the bucket, and Anthropic's access to it, while **Storage destinations** shows it as **Draining**.
3. Remove Anthropic's access last, by removing the bucket's IAM roles.

Step 3 waits until the storage destination's delete finishes or her Anthropic account team says to go ahead. On Claude Platform on AWS, the bucket stays **Draining**, so she would plan to keep it and the access.